A language-tutoring app runs an agent for each lesson, and every lesson starts from zero. The developer has been pasting notes about a learner's weak verb tenses into the opening message by hand, and wants the agent to keep that knowledge from Monday's lesson to Thursday's.

Claude Managed Agents (beta) has a feature built for this: the memory store. A memory store is persistent memory that is scoped to a workspace and survives across sessions, so its contents are still there after one session ends and another begins. Inside it are memories, which are individual text documents.

The developer creates a store with `POST /v1/memory_stores`, using the beta header `anthropic-beta: agent-memory-2026-07-22`. Each new lesson's session then attaches that same store when the session is created, through this entry in `resources[]`:

```json
{"type": "memory_store", "memory_store_id": "<store ID>"}
```